A contractor named Tomás is writing a reusable Terraform module for a logistics firm. Callers will pass in the identifier of an existing skill, and he is tempted to add a check that rejects any value with an unexpected length or pattern. The reference for the `anthropic_beta_skill` data source in the Anthropic Terraform provider (public beta) gives him a reason to drop that check: the format and length of skill IDs may change over time, so a rule fitted to today's IDs could later reject valid ones.

The identifier appears in two places. The optional `skill_id` argument, a String, is the unique identifier for the skill. The read-only `id` attribute has the same meaning and carries the same warning.

```hcl
data "anthropic_beta_skill" "routing" {
  skill_id = var.skill_id
}

output "skill_id" {
  value = data.anthropic_beta_skill.routing.id
}
```